Section 8.1 (Efficacy Assessments) of the clinical-trial-protocol skill's FDA clinical protocol template, in anthropics/healthcare, may list and describe six kinds of procedures, as applicable. They are physical examination; radiographic or other imaging assessments; biological specimen collection and laboratory evaluations; special assays or procedures (e.g., immunology assays, pharmacokinetic studies, flow cytometry assays, microarray, DNA sequencing); administration of questionnaires or other instruments for patient-reported outcomes, such as a daily diary; and procedures completed during the study as part of regular standard of clinical care.